**`service_tier: "priority"` in usage and cost data**

`service_tier: "priority"` marks requests served under a Priority Tier commitment on the usage endpoint of Claude Platform's beta Usage and Cost Analytics API. On the cost endpoint, those requests add zero token cost to `amount` (after discounts) and to `list_amount` (list prices), since the commitment already covers them. The fee for the commitment is billed separately, and this API's data doesn't include it.